**Q: Walk me through it. What happens, in order, when Caylent Accelerate modernizes a database?**

Accelerate, Caylent's agentic delivery system built on Claude, does three things before any translation begins: it parses the full inventory, classifies every object by complexity, and retires dead code.

Claude then translates the active objects into the target database dialect and tests them. A guardrail agent, one of the pipeline's specialized Claude agents, validates each translation before it commits. At the end, a summary agent turns the results into a business-ready assessment that includes time and cost projections.